**Git through Claude Code**

Claude Code makes Git operations conversational, so a user in a terminal session describes the version control task in words. Simple requests and more complex ones are both phrased as prompts, one at a time:

```text
what files have I changed?
commit my changes with a descriptive message
create a new branch called feature/quickstart
show me the last 5 commits
help me resolve merge conflicts
```

The first two cover everyday checking and committing, while the last three handle branches, history and conflicts.